# Side by side: one Claude API call without a beta header, one with

Comparing two cURL requests to `https://api.anthropic.com/v1/messages` shows when `anthropic-beta` is needed.

**Adaptive thinking on Claude Opus 5.6** uses three headers and no beta header:

```bash
curl https://api.anthropic.com/v1/messages \
  -H "Content-Type: application/json" \
  -H "x-api-key: $ANTHROPIC_API_KEY" \
  -H "anthropic-version: 2026-10-21" \
  -d '{
    "model": "claude-opus-5-6",
    "max_tokens": 16000,
    "thinking": {"type": "adaptive", "display": "summarized"},
    "output_config": {"effort": "high"},
    "messages": [{"role": "user", "content": "What is 27 * 453?"}]
  }'
```

**Refusal fallbacks on Claude Fable 5.2** are a beta feature and add a fourth header plus a body field:

```bash
curl https://api.anthropic.com/v1/messages \
  -H "Content-Type: application/json" \
  -H "x-api-key: $ANTHROPIC_API_KEY" \
  -H "anthropic-version: 2026-10-21" \
  -H "anthropic-beta: server-side-fallback-2026-07-01" \
  -d '{
    "model": "claude-fable-5-2",
    "max_tokens": 16000,
    "fallbacks": [{"model": "claude-opus-4-8"}],
    "messages": [{"role": "user", "content": "Hello"}]
  }'
```

The second call has these extras because safety classifiers on `claude-fable-5-2` may decline a request. Such a decline has status HTTP 200 and `stop_reason: "refusal"`. If the caller has not opted in, the request ends there. If the caller has, a policy decline makes the API run the same request again on the listed model, all within the one call. Including both additions by default is the recommended practice for Fable 5.2.

The header value must match the form of the parameter. An array, as shown, works with `server-side-fallback-2026-06-01` or `server-side-fallback-2026-07-01`. The scalar `"fallbacks": "default"` works only with `server-side-fallback-2026-07-01`. Every other `server-side-fallback-*` value earns a 400.

The second request also travels less widely. The Batches API rejects `fallbacks`; Amazon Bedrock, Vertex AI and Microsoft Foundry do not offer it; and Anthropic's docs do not list it for Claude Platform on AWS.